**The `initiate` command in Claude for Financial Services**

Anthropic's GitHub repository anthropics/financial-services, titled Claude for Financial Services, collects reference agents, skills and data connectors for investment banking, equity research, private equity and wealth management. Part of it is organized as vertical plugins, which bundle skills, slash commands and data connectors by financial-services vertical. The equity-research vertical plugin includes a command named `initiate`, and its definition lives at `plugins/vertical-plugins/equity-research/commands/initiate.md`.

The whole file is short:

```markdown
---
description: Create an initiating coverage report
argument-hint: "[company ticker]"
---

Load the `initiating-coverage` skill and begin the 5-task workflow to create an institutional-quality initiation report.

If a ticker is provided, use it. Otherwise ask the user which company to initiate on.
```

Two fields sit in the header between the `---` lines. The `description` field states the purpose, "Create an initiating coverage report". The `argument-hint` field, "[company ticker]", indicates that the command takes a company's ticker as its argument.

Below the header are the instructions for Claude. The first sentence hands the work to a skill: Claude is to load `initiating-coverage` and start that skill's 5-task workflow, whose goal is an institutional-quality initiation report. The command file does not list the five tasks itself. The remaining instructions settle which company the report covers. A ticker supplied by the user is used, and when none is supplied, Claude is to ask the user which company to initiate on.

The repository's README states that nothing in the repository constitutes investment, legal, tax or accounting advice. Its agents draft analyst work product, such as research notes, for review by a qualified professional.